Amara is writing a teardown runbook for a consultancy that shuts down automation when a project ends. An earlier draft put the cleanup steps in alphabetical order, and she wants to know which items have to go first.

In the Claude API, federation rules come first. Archiving a service account (a named non-human identity in the organization) and archiving an issuer follow the same rule: the archive request is rejected with HTTP 400 while a live, meaning non-archived, federation rule stands in the way.

For a service account, the blocking rules are those that still target it. Amara's runbook therefore says to archive those rules or change their target to another service account, and only then call `POST /v1/organizations/service_accounts/{service_account_id}/archive` with an `org:admin`-scoped OAuth access token. She places issuer archival after the federation rule cleanup as well.